**Decision guide: `description` or `instructions` for a Claude Managed Agents memory store?**

A memory store is a named container of text files that a Claude Managed Agents agent can read and write across sessions (public beta as of April 24, 2026; the API may change). Two text fields tell Claude about a store, and they are set at different moments.

**Use `description` to say what the store is for.** It is set when the store is created. Whenever that store is attached, the text is rendered into the agent's system prompt, so write it for Claude to read. In the Python SDK:

```python
store = client.beta.memory_stores.create(
    name="Shopper Preferences",
    description=(
        "Personal shopping preferences for a single customer: "
        "sizes, style, budget, favorite brands, and materials to avoid."
    ),
)
```

The returned object carries an `id` that begins with `memstore_`.

**Use `instructions` to say how to use the store in one session.** This field belongs to the attachment, an entry of type `memory_store` in the `resources` array passed at session creation:

```python
session = client.beta.sessions.create(
    agent={"type": "agent", "id": agent.id, "version": agent.version},
    environment_id=environment.id,
    resources=[
        {
            "type": "memory_store",
            "memory_store_id": store.id,
            "access": "read_write",
            "instructions": (
                "Check it at the start of every conversation "
                "and update it whenever you learn something new."
            ),
        }
    ],
)
```

Here `agent` and `environment` are objects created earlier with `client.beta.agents.create` and `client.beta.environments.create`.

| What you want to tell Claude | Field |
|---|---|
| The store's purpose, true in every session | `description` |
| When to check or update this store in this session | `instructions` |